**Worked Example: From a Bakery Idea to a Cart with the GoDaddy Plugin for Claude**

Suppose that a person wants to open a small bakery and has no GoDaddy account. The GoDaddy plugin for Claude, according to its listing in the Claude marketplace, is meant to serve this starting point: a user brings a business idea, sees available domains and explores services for getting a small business running, and no account is required. The steps below match the bakery owner's needs to the plugin's tools by the names of those tools.

1. **Looking for a name.** The owner describes the bakery in chat and asks for domain ideas. The plugin has two domain tools, and `suggest_domains` is the one whose name fits this request.
2. **Testing a favorite.** With one domain in mind, the owner asks whether it is available. The other domain tool, `check_domain_availability`, fits here.
3. **Building a cart.** Three tools deal with carts: `create_cart`, `get_cart` and `update_cart`. Their names correspond to starting a cart, retrieving it and changing it.
4. **Paying.** The listing says that the user builds a cart and pays on GoDaddy.com, so the bakery owner completes the payment on that site.

Email is handled by a separate pair of tools, `check_mailbox_eligibility` and `create_mailbox`. The listing presents setting up new mailboxes as something for people who are already GoDaddy customers.